**Where the protocol skill finds its sample size results**

After a successful sample size run, Claude needs both the computed numbers and the assumptions behind them. The numbers are the per-arm size (`n_per_arm`), the total (`n_total`) and the dropout-adjusted size, along with the endpoint type. The assumptions are alpha, power, dropout and either effect_size with std_dev or the proportions p1/p2. According to the clinical-trial-protocol skill in the anthropics/life-sciences GitHub repository, all of these are to be extracted from one file, `waypoints/02_sample_size_calculation.json`.